# Worked example: assessing a meeting notetaker

A hypothetical team uses an AI meeting notetaker and wants to know whether it is a personal tool or closer to a teammate. One member, Dana, runs the "Tool or teammate?" exercise from Claude Academy's course *Building Effective Human-Agent Teams*. The exercise accepts any AI tool a team relies on, so a notetaker fits, as would a chat assistant or the AI inside the team's documents.

Three questions come one at a time.

**Whose name and sign-in does it act under, its own or yours?** Dana answers that it uses hers.

**Are the team's goals remembered from one conversation to the next, or does it start fresh?** It starts fresh, she says.

**Can it read what the team writes in shared spaces, or just what you paste in?** Only what she pastes.

All three answers point toward a personal tool. Compare the last two with a multiplayer agent, the course's term for an agent that operates as itself within a team. Such an agent accumulates memory over time from everyone who works with it, whereas Dana's notetaker keeps no goals between conversations. A multiplayer agent also stays current through the context its team shares, whereas this notetaker sees only Dana's pasted text.

The exercise closes with three outputs: which kind of tool this is today, what the team is probably re-explaining or losing as a consequence, and the smallest change that would take it one step toward teammate. Dana records that smallest change.